The Wealthbox connector for Claude includes tools for retrieving records from Wealthbox, the CRM built for financial advisors and wealth management firms. The Claude marketplace listing shows twelve whose names begin with "Get": `GetContact`, `GetCustomFieldValue`, `GetCustomObject`, `GetCustomObjectType`, `GetEvent`, `GetMeeting`, `GetNote`, `GetOpportunity`, `GetOpportunityPipeline`, `GetOpportunityStage`, `GetProject` and `GetRepeatingTask`.